When a request to delete a pending organization invite through the Claude API fails with HTTP status 403, the response body is worth inspecting. The field to check is `error.details.error_code`, which is where endpoint error codes are reported. For Delete Invite (`DELETE /v1/organizations/invites/{invite_id}`), the code paired with status 403 is `sandbox_egress_restricted`, although any method of the API can return general HTTP errors too.